**I'm parsing a streamed Claude API response by hand, and the events carrying text have a field called `index`. Is it a sequence number for the chunks?**

It identifies a content block rather than counting chunks. A Claude response is made up of content blocks, and during streaming the text arrives in pieces called text deltas. According to a reference answer in the Claude Cookbook's retrieval augmented generation (RAG) guide (July 2, 2024), the `index` field tells you which specific content block a text delta applies to.

Its purpose is tracking: your parser reads `index` to find the right block and updates that block's content with the incoming text. In the guide's recorded evaluation, Claude 3.5 Sonnet accepted an answer that explained the field in terms of the Message content array.